A prototype for a Model Context Protocol (MCP) Specification Enhancement Proposal (SEP) is the working code needed before acceptance, and it has several jobs. It should show that the core functionality works as described and that the API design is practical and ergonomic. It should surface edge cases and implementation problems. It should also be runnable by reviewers, using setup instructions included with it.